**Grounding and human oversight: the Epilepsy Foundation's working principle for AI**

The Epilepsy Foundation is a US nonprofit serving people with epilepsy. Its mission is to ensure that no one faces epilepsy alone. When Anthropic asked its Chief Technology and Innovations Officer, David-Alexandre Jost, which principle he keeps returning to across grant writing, analysis and everything the Foundation is rolling out, he answered in one sentence: "Ground it in what you can stand behind, and keep humans in the loop."

The first half of that sentence concerns grounding, which means tying an AI system's work to material the organization trusts. Jost said that every use of Claude at the Foundation begins this way. One case is Sage, the Foundation's public, Claude-powered epilepsy assistant. It answers only from medically reviewed content and tells a person when it does not have an answer rather than guessing. The content on epilepsy.com that Sage draws on is not published until the editorial board and the marketing team have approved it. The other case Jost named is his own grant writing, which relies on context about how he describes Sage's technical pieces and its strategy.

Jost argued that the benefits build on each other once this starting point is sound: "Get that right, and the tools compound." As his example, he pointed to the context that let him draft a submission for the AWS Imagine grant in a single day. In his view, that same context can be useful throughout the Foundation, on the condition that people know how to use it.